**A refused bucket halts everything in the save**

If Anthropic refuses the bucket you picked for Transcripts and Safety Cases, the entire save stops. The refusal comes from a check, made at the moment you save, of whether the bucket is set up for those files. You meet it on Claude Platform with Enterprise Frontier Safeguards (EFS, in beta) when you select a customer-owned bucket under **Safety Case and Transcript storage** on a workspace's Data retention page in the Claude Console.